**`repo_ids_added` and `repo_ids_removed`**

`repo_ids_added` and `repo_ids_removed` hold numeric GitHub repository IDs in the `github_access_changes` entries of a `ccr_agent_proxy_profile_updated` activity (Claude Compliance API, `GET /v1/compliance/activities`). They follow the same order and 100-entry cap as the name lists `repos_added` and `repos_removed`. The IDs are the authoritative identity of the repositories, and a Claude Code agent proxy profile's access is enforced against IDs, not names. Names are display-only labels resolved when the event was recorded. They may lag a repository rename, and an unavailable name is replaced by the numeric ID.